**How do I mark up samples in a prompt so Claude doesn't confuse them with my instructions?**

Use XML tags. Each sample goes inside its own `<example>` tag, and when you have several, an outer `<examples>` tag holds the group. This structure lets Claude distinguish the examples from the instructions around them.

```xml
Write a one-line product description in the style of these examples.

<examples>
  <example>A steel kettle that boils a liter quietly.</example>
  <example>Wool socks, reinforced at the heel, for long hikes.</example>
  <example>One notebook, 200 dotted pages, lies flat on any desk.</example>
</examples>
```

Here the instruction sits outside the tags and the samples sit inside them. The convention is a general technique for current Claude models, including Claude 4.6 and later models and Claude Haiku 4.5.